Identifying an operation and the place where it runs takes two columns on the estimator's internal sheet. The sequence value `op_seq` and a description of the operation go in the column named Op. The location is taken from either the routing or the machine class map and goes in the column named Work center / cell. Both belong to the one-row-per-operation layout that the Claude for Manufacturing plugin's quote-build skill uses.